GitHub traffic from a Claude Code session on your own hosts can reach Anthropic as a relay from a proxy in your network rather than over the session child's WebSocket. Anthropic receives that traffic, which can include secrets that sessions send. This path appears when a self-hosted environment (public beta, Team and Enterprise plans, off by default) combines Anthropic-managed git with a self-hosted Agent Proxy, itself a public beta that needs Claude Tag.